External Keys and Workspaces in the Anthropic CLI (`ant`) gained a `user_profile_id` field on 2026-10-26, in version 2.4.0. Before that, enforcement status, actions and a filter had been added in 2.1.0 on 2026-10-21. The feature behind these changes reached general availability on 2026-10-19 in version 1.43.0, under the name User Profiles.